Claude Haiku was the only model behind voice mode in the Claude apps until Anthropic's update of July 23, 2026. Anthropic had picked Haiku for voice because of its speed. In the company's own assessment, that choice kept conversations "quick, but not always deep." The July update brought Claude Opus and Claude Sonnet, which Anthropic describes as models designed for hard problem-solving, into voice mode alongside Haiku.